Replay is the recovery step for message threads, the beta feature that lets the Claude Messages API hold a conversation briefly. You need it when a continue request fails with a 404 error whose code is `thread_not_found`, meaning the API can no longer continue that thread. Build a new request with `"thread": {"type": "create"}` and put in the full conversation, the messages you were trying to send, `system` and `tools`. Later turns continue from the `id` of the response to that request.